Drafting an offer letter for a top candidate, modelling band scenarios, pricing a role and finding flight risks across a team can all be done within a single Claude conversation, according to Ravio. The claim appears in Ravio's Claude marketplace listing for the Ravio MCP, the integration that gives Claude access to Ravio's compensation data. Using it requires an Admin, HR, Market Analyst, or Recruiter role on a paid Ravio plan.